**Are there older versions of Claude's computer use tool, or is the toolset the only option?**

There are two older ones, and both are in beta. The computer use tool gives Claude screenshot, mouse, and keyboard control of a desktop that your application runs. Besides the `computer_toolset_20260801` toolset, you can declare these versions on models that support them:

| Tool version | Beta header |
| --- | --- |
| `computer_20251124` | `computer-use-2025-11-24` |
| `computer_20250124` | `computer-use-2025-01-24` |

Whichever earlier version you choose, its beta header has to accompany every request, for example `anthropic-beta: computer-use-2025-11-24`. Sending it once at the start of a conversation isn't enough. The parameters for both versions are described in the beta Messages API reference.